**Credential Review: Four Findings on Defense Access Grants**

These review notes assess credential handling under Defense Access in Anthropic's Cyber Verification Program, ahead of the Cutoff Date of December 15, 2026.

**Finding 1: an organization's three scanners share one API key, committed to a repository and rotated monthly.** This breaks all four interim conditions. Until the Cutoff Date, each key must live in a secrets manager or password manager, belong to a single person or workload, stay out of source code, and be replaced at least every 7 days. The fix is temporary in any case, since Anthropic may limit key lifetime to 7 days and may disable API keys on the Granted Workspace (the workspace the grant covers) from the Cutoff Date.

**Finding 2: an individual grant holder keeps two keys.** An individual is permitted one. It must be kept in a password manager or local secrets store, never shared or placed in source code, and replaced at least every 7 days. Anthropic may apply the same 7-day lifetime and may disable keys from the Cutoff Date.

**Finding 3: that individual plans to keep a key for batch jobs into 2027.** Static or long-lived credentials must be out of use by December 15, 2026. Workloads need Workload Identity Federation where programmatic access is offered, while Claude Code, Claude Console, and claude.ai authenticate through OAuth.

**Finding 4: the organization's cloud jobs hold exported secrets.** By the Cutoff Date, stop using the downloaded service account JSON key file on Google Vertex, the IAM user access key pair on Amazon Bedrock, and the API keys and exported service principal client secrets or certificates on Azure AI Foundry. Short-term Bedrock API keys remain acceptable if they expire within 12 hours or the session length, whichever is shorter. Red Team Access carries these same cloud prohibitions.